# Human review and storage rules in Create Workspace

The Claude API's Create Workspace endpoint (`POST /v1/organizations/workspaces`) accepts an optional `inference_data_privacy` field, which requires `efs-2026-10-01` in the `anthropic-beta` header. Three settings inside it interact. `human_review` says whether Anthropic's human review applies. `safeguards_storage` says where the data retained by Anthropic's safeguards systems goes. `transcripts_storage` says where copies of transcripts go. External Storage is the customer's own storage, and `internal` means no External Storage.

Four HTTP 400 errors enforce the rules among these settings.

First, Anthropic doesn't offer human review of data held in a customer's own storage. A request that would leave `safeguards_storage` on External Storage while `human_review` is enabled is refused with `human_review_on_with_external_storage`. The two ways out are setting `human_review` to `disabled` and setting `safeguards_storage` to `internal`.

Second, switching review off is not a choice an organization makes alone. It needs Anthropic's approval for the organization, and without it the response is `approval_required`. Approval is requested through Anthropic support.

Third, an organization that disables human review takes on reviewing its own flagged requests. `transcripts_storage_required` is returned when review would be disabled while `transcripts_storage` isn't set to External Storage, since that storage is the only place where the organization can receive those requests for that Workspace.

Fourth, some Workspaces can't take the requested review setting. The code in that case is `human_review_not_available`. The request has changed nothing, and the error's `message` describes what to do instead.

These rules chain together. Resolving the first error by disabling review brings the approval rule and the transcripts rule into play.